Four questions tell you whether the network could break model calls once self-hosted Claude Managed Agents is upgraded from 0.16.0 or earlier. Does a proxy insert `cache_control` into those calls? Are requests to the Claude API filtered by a proxy? Does your `anthropic-messages` model gateway refuse streaming? Does that type of gateway refuse web tools? A yes to any of them marks a problem on the route from your server to the inference provider, and it calls for extra upgrade work.